**`notifications/tools/list_changed` in MCP**

`notifications/tools/list_changed` is the message a Model Context Protocol (MCP) server, in protocol version 2026-07-28, delivers on a subscription stream when its available tools change. It is sent only after the server has acknowledged the client's `subscriptions/listen` request. Example triggers are new functionality becoming available, existing tools being modified, and tools becoming temporarily unavailable.

```json
{
  "jsonrpc": "2.0",
  "method": "notifications/tools/list_changed",
  "params": {
    "_meta": {
      "io.modelcontextprotocol/subscriptionId": 4
    }
  }
}
```